**Q: I've never used an AI stylist. If I open Style Advisor on JCrew.com, what do I do and what do I get back?**

You describe what you need, for example an outfit for a beach wedding or something to wear to a first job interview. J.Crew's Style Advisor, which launched on November 12, 2026 and uses Claude, replies with complete looks drawn from J.Crew's own photo shoots. The first answer does not have to be the last one, because you can keep refining from there. Anthropic's article on the launch describes the result of this back-and-forth as shopping becoming a visual conversation.